A campsite booking app copies its full site-rules text into the body of each question it sends to Claude. The developer would prefer to store the rules on Claude Platform and point at them with a short reference.

The Claude Files API offers that reference. In the Anthropic PHP SDK, `$client->files->upload()` returns an object with an `id`, and that value goes into a `document` content block whose `source` has type `file` and a `fileID` key:

```php
use Anthropic\Core\FileParam;

$file = $client->files->upload(
    file: FileParam::fromResource(fopen('site-rules.txt', 'r'), contentType: 'text/plain'),
);

$rulesBlock = ['type' => 'document', 'source' => ['type' => 'file', 'fileID' => $file->id]];
```

`$rulesBlock` then goes into a message's `content` array. The key is spelled `fileID`. The Files API is out of beta and needs no beta header on SDK 0.43.0 or later.